A 200 status from the Claude API does not prove that a structured outputs response follows its JSON schema. Claude retains its safety and helpfulness properties, and when it declines on safety grounds, its message overrides the schema constraints. The caller still pays for the generated tokens. To detect this case, check whether `stop_reason` equals `"refusal"`.